After a phone call, an account manager at a catering supplier remembers only part of a client's name and needs to find the right record, pull it up and set a follow-up for next week. The Zoho Desk plugin for Claude has MCP tools for each step. It offers three search tools, one per kind of record: `searchTickets`, `searchContacts` and `searchAccounts`. For retrieval, `getAccount` fetches an account and `getContact` fetches a contact. The follow-up corresponds to `createTask`, the plugin's tool for creating tasks. In her case, `searchContacts` or `searchAccounts` fits the lookup, `getContact` or `getAccount` fits opening the record, and `searchTickets` is there if she also needs to find a ticket. The plugin is listed as Zoho Desk in the Claude marketplace.